**Checking many marketplace branches in a row**

Someone validating a batch of branches and archives in a Claude Enterprise organization has two numbers to plan around. The first is 10: switching between the repository and archive endpoints of the Plugins API gains nothing, as together they permit 10 validations per minute per organization, each also counted as a read. The second is 120 seconds, the longest one validation can run, which a client timeout should comfortably exceed. A validation cut off at that point sets `manifest_error_code` to `marketplace_validate_deadline_exceeded`.